**Artifact tool in local Cowork sessions that skip approvals**

The Artifact tool became stricter about local files in Claude Code 2.1.268 (September 10, 2026). The change applied to local Cowork sessions that were set to skip all approvals. In such a session, the tool refused a local file that sat outside the session's folders or behind a symlink. Before the change, it had read such a file without asking.